**To keep things light I turn thinking off on smaller Claude models, then I'd bump effort for single messages. Any catch?**

There is one on Claude Sonnet 5.5 and Claude Haiku 5.5: both accept per-message `effort` only while thinking is on. Per-message `effort` is the beta (`mid-conversation-output-config-2026-07-01`) that sets effort in a system message's `output_config`, and the conflicting thinking setting differs by model:

| Model | Setting that conflicts | Result |
|---|---|---|
| Claude Sonnet 5.5 | `between_tools` | 400 |
| Claude Haiku 5.5 | `disabled` | 400 |

So for these two models you have to pick. Either turn thinking on and vary effort by message, or keep `between_tools` or `disabled` and leave per-message `effort` out of the request.